`/plugin marketplace add` is the Claude Code command that adds a plugin marketplace, a catalog of plugins defined by a repository. To add a third-party one, run it inside a Claude Code session and pass the repository as owner and repository name:

```
/plugin marketplace add <owner>/<repo>
```

Third-party marketplaces are not reviewed by Anthropic, so go through the "Plugin security and trust" guidance before running the command.